Reading a page's content in Brave Browser is the job of a tool called `get_page_content`, and running JavaScript there is the job of `execute_javascript`. Claude gets both tools, alongside others for managing tabs and for navigating, from Brave (AppleScript), an extension listed in the Claude marketplace on claude.com.